**Positional prompts as a cure for ambiguous instructions**

Positional prompts tell Claude where on the screen an element sits, as in "the blue Submit button in the bottom-right". With the computer use tool, they address one particular symptom: Claude clicks an entirely different element from the one intended. That symptom usually comes from an ambiguous instruction or from visually similar elements near the target. A second fix works alongside the first, which is to break the interaction into smaller steps instead of requesting it all at once.